Typing `client.organization.rate_limits` into a TypeScript file gets a developer at a wedding-venue marketplace nowhere. She copied the name from a Python snippet. Her colleagues on the Go, C# and PHP services will need to read Claude's throughput ceilings too.

The Rate Limits API has an organization resource and a workspace resource in each Anthropic SDK, named in that language's style:

- **TypeScript:** `client.organization.rateLimits` and `client.organization.workspaces.rateLimits`
- **C# and Go:** `client.Organization.RateLimits` and `client.Organization.Workspaces.RateLimits`
- **PHP:** `$client->organization->rateLimits` and `$client->organization->workspaces->rateLimits`

The first path in each pair covers limits applied at the organization level, and the second covers a workspace's limits. All of them are Admin API endpoints. Each service needs a Console Admin API key, an access token with the `org:admin` scope, or an organization-scoped personal or service account key. A workspace key doesn't work.